A data analyst has installed `ant`, the official Claude Platform CLI, and wants to know how to prove who she is before sending anything to Claude. Her teammate has the same question about a nightly script that already has a key assigned to it.

The `ant` CLI offers two basic ways to authenticate. The analyst can log in with her Claude Console account:

```sh
ant auth login
```

For the script, the teammate can instead put an API key from the Claude Console into the `ANTHROPIC_API_KEY` environment variable:

```sh
export ANTHROPIC_API_KEY=...
ant models list
```

Either method is enough to start making requests. When it's unclear which credentials the CLI has picked up, `ant auth status` shows the ones in use.